Whether you edit a ConfigMap or create one depends on the current state of your Kubernetes install of self-hosted Claude Managed Agents. The goal is trusting the private authority that signed a Model Context Protocol (MCP) host's certificate. An install whose server values file already names a trusted ConfigMap gets the certificate added to that ConfigMap's `ca.pem`. Any other install needs a new ConfigMap, made with `kubectl -n cma-server create configmap cma-trusted-ca --from-file=ca.pem`, plus the value `cma-trusted-ca` in `server.trustedCA.configMapName`.